**Answering several tool calls, including unrecognized ones**

One Claude API response may contain multiple tool calls, and a subagent in Anthropic's orchestration-mode example (Python SDK) replies to them in one user message. That message is skipped only when the final report, submitted through `report_findings`, has finished the subtask. If a call names something other than `bash` or `report_findings`, its reply says the tool is unknown and carries `is_error` as true. Each reply is linked to its call by `tool_use_id` and has the type `tool_result`.

```python
case _:
    output, is_error = f"unknown tool: {block.name}", True

# entry built for each tool_use block
{"type": "tool_result", "tool_use_id": block.id,
 "content": output, "is_error": is_error}
```